An IT program lead has to decide who gets an AI assistant first and is looking for a company that widened access in stages. She would like to know which roles came first and how far the group grew.

Travelers followed a path she can describe. According to Anthropic's customer case study "Deepening risk expertise through AI," in January 2026 Travelers provided Claude assistants to nearly 10,000 people in four kinds of roles: engineers, data scientists, analysts and product owners. Access has since expanded to nearly 25,000 employees, and the case study says the expansion came "with meaningful impact."

On her planning slide she writes two points. The first is dated January 2026, with nearly 10,000 people and the four roles. The second is the later total of nearly 25,000 Travelers employees with Claude assistants.